Sandbox state in Claude Managed Agents (beta) is kept for 30 days after the sandbox is created. The period is counted from creation. This rule differs from the one for session history, which is kept until you delete the session, and from the one for files a session produces, which are deleted together with the session.